**Q: I believe `k12-lesson-differentiation` tries the same lookup first for a Texas math standard as for a Common Core one. Correct?**

Correct. The skill's math reference, in Anthropic's k12-teacher-skills repository, tells Claude to begin by calling `find_standards_progression_from_standard` with the teacher's standard code. This is a lookup in the Learning Commons Knowledge Graph. If the Knowledge Graph returns a predecessor standard for the teacher's framework, Claude is to use it verbatim as the prerequisite. The reference calls this the preferred path regardless of whether the framework is Common Core (CCSS), Texas's TEKS or another state system. Two fallbacks follow only when the lookup yields no result: a CCSS proxy, then a plain-language concept description.